# OpenTelemetry events and the Analytics API for Claude Code plugins

OpenTelemetry events and the Analytics API are the two sources a Claude Code administrator can use to measure plugin cost and usage across every machine in an organization. Claude Code exports the OpenTelemetry events to the organization's own backend, but only after an exporter has been configured. The Analytics API, available on the Enterprise plan, draws on Anthropic's records and requires no exporter at all.